**Worked example: answering an editor's three questions about Claude Opus 5.5**

A small publisher has been drafting book blurbs with Claude Opus 5.5 on claude.ai and now wants to automate the job through the Claude API. The editor sends the developer three questions.

**1. "What would a month cost?"** The developer assumes 10 million input tokens and 2 million output tokens. Claude Opus 5.5 costs $4 per million input tokens and $20 per million output tokens, so the sum is 10 × $4 + 2 × $20 = $80. Batch API requests are discounted 50% on input and output, which brings the same volume to $40. The estimate ignores prompt caching, where read prices vary from model to model. For those rates, the batch discounts, and the rest of the price list, the developer attaches the Claude Platform Pricing page: https://platform.claude.com/docs/en/about-claude/pricing.

**2. "Can we see the prompt it was using on claude.ai?"** Yes. The system prompt that Claude Opus 5.5 uses on claude.ai and the Claude apps is published in the Claude Platform release notes, and the developer forwards https://platform.claude.com/docs/en/release-notes/system-prompts/claude-opus-5-5.

**3. "Does that page also cover safety testing?"** That topic belongs to another document. Safety evaluations and deployment decisions for Claude Opus 5.5 are in its system card, at https://www.anthropic.com/claude-opus-5-5-system-card.

The developer closes the reply with one caveat about the model itself. Claude Opus 5.5 is a legacy model that is still available, and Anthropic suggests considering a move to Claude Opus 5.6, the current Opus model. Claude Opus 5.6 has the same $4 and $20 base prices, so the $80 figure would not change.